"Web Chat Campaign Launch" is a Zoom Contact Center scenario in the contact-center skill of the Zoom plugin, a partner-built plugin in Anthropic's knowledge-work-plugins repository. Its goal is that a product team controls targeting in admin without a code redeploy. The flow has four steps: add the campaign web tag script, wait for `zoomCampaignSdk:ready`, call `open/show/hide/close` programmatically as needed, and listen for engagement events, which serve analytics and CRM writes.